The audit path of an inclusion proof is the list of sibling hashes in the `hashes` field that `GET /v1/compliance/transparency_log/inclusion` returns for the Access Transparency log (beta, Compliance API). Each hash is base64, and the order runs from the leaf up to the root of the Merkle tree. Check the path against the bytes of the event as you fetched them from the Activity Feed. The checkpoint to verify against is the latest signed one, which arrives in the `checkpoint` field of the same response.